**Can I ignore medium-risk sessions?**

*Risk detection on our self-hosted Claude Managed Agents server labeled a few sessions medium. I figured medium means a minor issue that isn't worth opening.*

Review them too. In risk detection, where Claude examines your agents' sessions, the level reflects what the agent did and how far it got:

- **High risk:** the agent did something risky, found a way to do it, or attempted to.
- **Medium risk:** the agent tried something risky and was blocked.

So a medium label doesn't tell you that the action was trivial. It tells you the agent went for something risky and got stopped, which is why those sessions deserve a look alongside the high-risk ones.